**To keep payloads tidy, my middleware trims and filters assistant content before the next turn. Which parts must it leave alone on Claude Fable 5.2?**

Leave the `thinking` blocks alone. On every turn of a Claude Fable 5.2 conversation, pass each one back unchanged, and that includes the empty ones, so a filter that removes blank content needs an exception for them.

Preserving the blocks doesn't carry them to an older model, though. Claude Fable 5.1 can't read Claude Fable 5.2's thinking blocks. If a router or fallback hands the conversation to Claude Fable 5.1, the API drops them and the request succeeds. Claude Fable 5.1 then works without that reasoning, which can raise cost and latency on the first turn after the switch.